Initiation, successful completion, test traffic and unique conversion are four categories that Claude is told to tell apart when checking conversion events with Automations.app's Ads Reporting & Optimization plugin, a Claude marketplace listing. The same guidance has Claude match a business milestone to its exact platform and first-party event. Both directions come from the skill called `ads-conversion-event-qa`.